**Can I reject a tool call from the terminal and explain why?**

*I assumed approvals for Managed Agents needed SDK code, or at best gave a bare yes or no.*

The `ant` CLI handles them interactively. Attach with `ant beta:sessions connect <session-id>`. When a tool call is waiting for approval, which happens under `always_ask`, or under `auto` with no determination, the input line turns into **Allow tool call?** and offers three choices:

- **Yes**
- **No**
- **No, and tell the agent why**

Your answer goes to the session as a `user.tool_confirmation` event. Pick the third option to type a reason, and the CLI sends that text as the event's `deny_message`.